**The claude-automation-recommender Skill: An Introduction**

Claude Code can be extended in several ways, and choosing among them depends on the project. The claude-automation-recommender skill addresses that choice. It belongs to the claude-code-setup plugin in Anthropic's GitHub repository anthropics/claude-plugins-official, and its job is to analyze a codebase and recommend automations tailored to it. Its frontmatter, the header block at the top of its SKILL.md file, declares the tools it uses:

```
tools: Read, Glob, Grep, Bash
```

The skill's description names the situations it is meant for: a user asks for automation recommendations, wants to optimize their Claude Code setup, mentions improving Claude Code workflows, asks how to first set up Claude Code for a project, or wants to know which Claude Code features to use.

Five kinds of automation are in scope, and the skill states what each is best for. Hooks take automatic actions on tool events, such as formatting on save, linting or blocking edits. Subagents are specialized reviewers or analyzers that run in parallel. Skills package expertise, workflows and repeatable tasks, and either Claude or the user can invoke them, the user by typing `/skill-name`. Plugins are collections of skills that can be installed. MCP servers integrate external tools, including databases, APIs, browsers and docs.

One limit governs all of this work: the skill is read-only. It inspects the codebase and outputs recommendations, but it does not create or modify any files. Users implement the recommendations themselves, or ask Claude separately to help build them.